An analyst at a logistics firm closes her laptop each evening and loses the searchable index of shipping procedures that she built that day. She wants it written to disk and restored the next morning.

The Claude Cookbook RAG (retrieval augmented generation) guide, published July 2, 2024, does this with two methods of its Python class `SummaryIndexedVectorDB`. `save_db()` creates the folder if needed and pickles one dict, with the cache of query embeddings serialized to JSON:

```python
data = {
    "embeddings": self.embeddings,
    "metadata": self.metadata,
    "query_cache": json.dumps(self.query_cache),
}
os.makedirs(os.path.dirname(self.db_path), exist_ok=True)
with open(self.db_path, "wb") as file:
    pickle.dump(data, file)
```

`load_db()` reverses the process. It reads the file with `pickle.load(file)`, assigns `embeddings` and `metadata`, and rebuilds the cache with `json.loads(data["query_cache"])`. The file path comes from the database's name: `./data/{name}/summary_indexed_vector_db.pkl`.